A wine-pairing assistant's developer saved a list of message IDs months ago and now feeds them, along with a few IDs copied from ordinary chat logs, into a script that fetches flagged messages. Several return 404 no matter how often she retries.

Three causes fit her list, and they hold on Claude Platform, Claude Platform on AWS, and Claude Models on Google Cloud (Anthropic managed) alike. A Safety Cases API message read can return a lasting 404 when the message has expired, when it is no longer flagged, or when none of the organization's Safety Cases lists it. The old IDs may fall under the first two, and the ones from ordinary logs under the third. She should confirm that each message appears in a Safety Case, check the limits on message reads, and investigate any message that stays unreadable another way.